**I'm nervous that `/apollo:sequence-load` spends my Apollo credits the moment I hit enter. Is that how it works?**

No. The `sequence-load` skill in the Apollo plugin for Claude Code and Cowork puts a confirmation step ahead of enrichment. After showing a preview of the matching people, it tells Claude to ask:

"Add these [N] contacts to [Sequence Name]? This will consume [N] Apollo credits for enrichment."

The placeholders stand for the number of contacts and the outreach sequence you chose, so the stated credit cost equals the number of contacts. The skill instructs Claude to wait for your confirmation before proceeding to enrich any leads.